When there are too many claude.ai projects to label by hand, or when the codes already live in another system that claude.ai should match, a Claude Enterprise organization can have software apply labels like `team` set to `research`. Those labels are called project tags, and the tool for writing them is the Admin API for project tags. Two limits apply. The feature has beta status, with the beta header `ce-project-tags-2026-10-09`. It is also restricted to Claude Enterprise organizations that are eligible, so being on Claude Enterprise isn't by itself a statement of access.